The first questions an earnings update should answer are "Beat or miss?" and "Up or down estimates?", so the conclusion goes at the top. Size and cause follow: a variance is stated in figures like "beat by $120M or 3%", along with the reason the company landed away from expectations. Calling a quarter "strong" without quantification is treated as an error. This approach is set out in the best-practices guide of the earnings-analysis skill, found in the earnings-reviewer plugin of Anthropic's anthropics/financial-services repository.